launch-your-agent is a Claude Code skill published in Anthropic's GitHub repository anthropics/launch-your-agent. Its intended user is a technical founder, and its job is to help that founder build whatever they want on Claude Managed Agents, abbreviated CMA. The repository's README names three kinds of thing the founder might build with it: an internal worker, a piece of their product, or a customer-facing agent.